The MRPeasy plugin in the Claude plugin marketplace, which offers read-only access to an MRPeasy manufacturing ERP account, includes two components. The first is named Mrpeasy and connects to app.mrpeasy.com. The second is named mrpeasy-data and is meant for questions, analyses and reports that use data from the connected account.